# Questions and answers: the Zoom plugin's Contact Center inventory

**What is the Zoom plugin?**
It is a Claude plugin for planning, building and debugging Zoom integrations. The plugin is partner-built and is published in the GitHub repository anthropics/knowledge-work-plugins.

**Where does it list the Zoom Contact Center API's endpoints?**
They appear in `contact-center.md`, a reference file within the plugin's `rest-api` skill. The file acts as the authoritative endpoint inventory for Contact Center and mirrors the OpenAPI document on Zoom's official API Hub.

**How much does the inventory cover?**
It records 278 endpoint operations, 157 path templates and 25 tags, which are the named groups that the operations are sorted into.

**Why are there more operations than path templates?**
A single path can accept several HTTP methods, and each pairing is listed as its own operation. For example, `/contact_center/system_statuses` takes both GET and POST.

**Which tags are the largest?**
Queues comes first with 35 operations. Users follows with 22, Address Books and Campaigns have 21 each, and Inboxes has 18. Together these five tags account for 117 of the 278 operations.

**Which tags are the smallest?**
Messaging has one operation, and so does SMS.